### Designing a schema for connections

**Asked by a database-minded developer:** I modeled Claude organizations and my user profiles as many-to-many for linked billing. Will Claude Platform allow that?

**Answer:** It won't. In Claude Platform OAuth linked billing (beta), a connection ties a customer's Claude organization to one of your user profiles, and both ends are limited. An organization can have only one connection to your app at a time, and each profile can have only one as well. An attempt that breaks either limit returns `user_profile_already_linked`.

Read the start of `error_description` to find the side in conflict: `This organization already has an active connection` or `This user profile already has an active connection`. The error doesn't name the profile that holds the connection.